**Q: My Zoom Video SDK app on macOS is misbehaving. Does the Zoom plugin for Claude have anything quick to run through before I start digging?**

It has a checklist written for that moment. The partner-built Zoom plugin for Claude, kept in Anthropic's knowledge-work-plugins repository on GitHub, includes a file titled "Video SDK macOS 5-Minute Preflight Runbook". Inside the plugin its path is `skills/video-sdk/macos/RUNBOOK.md`, and its opening instruction is "Use this before deep debugging."

The runbook has you confirm the integration surface, the required credentials, the lifecycle order, event and state handling, and cleanup. After those checks it offers three quick probes, a short decision tree that maps symptoms to likely causes, and pointers to the official Zoom documentation.